**`limit` query parameter (List API Keys, Claude API)**

`limit` sets the number of items returned per page by the Claude API's List API Keys endpoint, `GET /v1/organizations/api_keys`. It is an optional number with a default of `20`, a minimum of `1` and a maximum of `1000`. The request below asks for pages of the largest allowed size:

```bash
curl "https://api.anthropic.com/v1/organizations/api_keys?limit=1000" \
    -H 'anthropic-version: 2026-10-21' \
    -H "Authorization: Bearer $ANTHROPIC_API_KEY"
```